`verdicts` is an optional array in the body of the beta Respond to Review Case endpoint of the Claude API. It holds an organization's conclusions on individual messages of a compliance review case, the record of messages that Anthropic flagged for it to review. The array need not cover every message in the case. Each `item_id`, the identifier from one of the case's `transcripts`, can appear once.

```json
{
  "determination": "no_violation",
  "verdicts": [
    {"item_id": "item_id", "determination": "no_violation"}
  ]
}
```